**Checking a registered key before attaching it**

Between creating an external key and attaching it to a workspace, customer-managed encryption key (CMEK) setup on Claude Platform includes a check through the Admin API. A passing result is `{"type": "external_key_validation", "status": "success", "error": null}`. Should `status` read `failure`, look at `error` for the reason. Python code runs the check by handing the `ekey_` ID to `external_keys.validate`.

```python
client = anthropic.Anthropic()

result = client.organization.external_keys.validate("ekey_<id>")
if result.status == "failure":
    print(result.error)
```